**Am I reading the Migration Kit right that the agents fixing build errors can't even compile their own patches?**

Yes. The survey build prompt in Anthropic's Claude Code Migration Kit (`prompts/05-survey-build.md`, used at Step 4) tells Claude to fan out fixers, the agents that repair build errors, per module slice of the error queue, with **no compiler access**. A fixer has two inputs: the error text and the source code. It writes its patch from those alone. Whether the patches worked shows up in the next round, because the daemon that owns the build is the only process that reruns the survey build and produces the next queue.